A logistics analyst scripts two charts: shipments piled by region with labels outside the bar ends, and volume against cost on a second scale. PowerPoint reports the file as corrupt.

Anthropic's `pptx` skill (anthropics/skills repository) describes both faults in the `pptxgenjs` library. On a stacked bar or column chart, `dataLabelPosition` must be `ctr`, `inEnd` or `inBase`, because `outEnd` corrupts the file. For the second chart, a combo series using `secondaryValAxis`/`secondaryCatAxis` needs both `valAxes` and `catAxes` on the chart options, with two entries each. Supplying only `valAxes` is not enough. Without both, `pptxgenjs` writes axis ids that it never declares, and PowerPoint discards that chart and reports the file as corrupt. The skill's checker reports both faults and names the fix:

```
python scripts/office/validate.py deck.pptx
```